**Q: Zyte Web Data plugin for Claude Code: plain HTML pages only, or sites built with JavaScript too?**

Both kinds are covered. The Zyte Web Data plugin analyzes target pages, and its Claude marketplace listing says this analysis supports static HTML as well as JavaScript-rendered content via the Zyte API. Static HTML is content that is already present in the page's markup, while JavaScript-rendered content is produced by scripts when the page runs. Page analysis is one part of the scraping lifecycle that the plugin handles, alongside building extraction schemas, generating page objects and navigation spiders, and running automated test crawls.